**Q: Who controls link sharing for Claude Docs on a Team or Enterprise plan, and where's the setting?**

Organization Owners make that decision. On Claude Team and Enterprise plans, Owners determine whether people can share Claude Docs with "Anyone with the link", the sharing choice that lets people open a view-only copy of the doc from its link. The control is called External sharing, and it sits in Organization settings > Artifacts. Anthropic described this in its Dec 14, 2026 Claude changelog entry, which also noted that "Anyone with the link" sharing is available on eligible Team and Enterprise plans and that most new docs shared this way open for people without a Claude account.